# Pull request: add a desktop runner based on `sampling_loop`

**What this adds.** A Python agent loop for Claude's computer use tool, taken from Anthropic's simplified example. The agent loop is the central piece of computer use: it passes Claude's requested actions to the environment and brings screenshots and command outputs back, over and over.

```python
TOOLS = [{"type": "computer_toolset_20260801"}]

def sampling_loop(model: str, messages: list[MessageParam], max_iterations: int = 10):
    for _ in range(max_iterations):
        response = client.messages.create(
            model=model,
            max_tokens=4096,
            messages=messages,
            tools=TOOLS,
        )
        messages.append({"role": "assistant", "content": response.content})
        tool_results = process_tool_calls(response)
        if not tool_results:
            return messages
        messages.append({"role": "user", "content": tool_results})
    return messages
```

Here `client` is `anthropic.Anthropic()`, and `process_tool_calls` is our helper that performs the requested computer actions in order and collects their results.

**Notes for reviewers.**

- Callers pass the model, for example `claude-opus-5-6`, and get at most 10 iterations unless they set `max_iterations`. Each request uses `max_tokens=4096`.
- Claude's turn is appended before any action runs, so the history holds the `tool_use` blocks that the results refer to.
- All results from a turn go back in a single user message.
- Both `return` statements hand back the `messages` history, whether Claude stopped requesting tools or the iterations ran out. The last message tells them apart: its role is `assistant` in the first case and `user` in the second.

**Planned follow-up.** Claude can return several actions in one response, called a batch action. When a batch finishes without `screenshot`, the helper will capture the screen and add it as an extra `image` block on the last result. Claude then always has the current screen state, and we avoid the round trip of waiting for it to ask.